**A channel manager can't change where Claude Tag sessions run**

On the Enterprise plan, a channel manager sets a Slack channel's default model, repositories, connections, and plugins for Claude Tag, but changing the sandbox setup for its sessions calls for an Owner. The Owner does two things: builds the setup a single time for the organization to share, then selects it for a channel, a workspace, or the organization-wide **Slack** page. That reusable setup is an organization-shared cloud environment, called simply an environment.